**One structured answer from a task that needs several tools**

Priya builds an internal dashboard in TypeScript. Her agent searches a repository, runs some commands and writes a prose summary, and a second script she maintains pulls the numbers out with regular expressions. The script breaks whenever the wording changes.

Structured outputs in the Claude Agent SDK replace that parsing step, and they work with multi-step tool use. Priya describes the result as a JSON Schema and passes it to `query()` in the `outputFormat` option (`output_format` in Python), as an object with `type: "json_schema"` and `schema`. The agent decides on its own which tools to use, then combines what they returned into a single response that matches the schema. The validated data arrives in `structured_output` on the result message. If validation doesn't succeed within the retry limit, she gets an error result instead of structured data.